Removing many projects or project files through the Compliance API can produce 429s even when the shared rate limit has room, if the projects are in the new projects experience. Both `DELETE /v1/compliance/apps/projects/{project_id}` on such a project and `DELETE /v1/compliance/apps/chats/files/{claude_file_id}` on one of its files are counted a second time. The refusal says `retry-after: 1`, only a floor on the wait, so repeated refusals need exponential backoff. The second counter is the parent organization's delete budget.